After two weeks of describing screens to Claude and checking preview links, a language tutor is happy with her lesson-booking app. She wants students to start using it, on the web and on their phones, and wonders where the launch actually happens.

She built the app with the Bubble MCP, the beta connection that lets Claude build apps on Bubble. According to Bubble's listing in the Claude marketplace, launching takes place in the Bubble editor, the visual workspace where everything Claude built is visible. When the tutor is ready, she deploys from the Bubble editor in one click. Publishing to the App Store and the Google Play Store is done from the editor too. Her next step is therefore to open the app in the Bubble editor and deploy and publish from there.